An automated bug-fixing service writes a running counter into every prompt, telling the model how many tokens the job is allowed and how many remain. The engineers set the allowance generously so that no fix would be cut short. After moving to Claude Fable 5.2, they want to lower their bill.

The counter itself is worth testing. When a harness displays a token budget for the task along with the remainder, the budget's size affects how much Claude Fable 5.2 spends. Anthropic tried removing a large budget on coding tasks at the `high` and `xhigh` effort levels, where effort is the setting that governs how much the model thinks and how many tokens it uses. Cost fell and performance stayed equivalent.

The engineers should run their own bug-fixing tasks with the budget text stripped from the prompt, then compare cost and fix quality against runs that include it.